Imports from two similar packages meet in a Java program that lets the Claude API SDK run tools automatically. The request builder, which also holds the tools through `.addTool(...)`, belongs to the beta package `com.anthropic.models.beta.messages`, while the model constant belongs to `com.anthropic.models.messages`. These are `MessageCreateParams` and `Model`. The finished request goes to `toolRunner`, producing the beta `BetaToolRunner`, an iterable of `BetaMessage`. In the example, `calculateSum` is an existing `BetaRunnableTool`.

```java
AnthropicClient client = AnthropicOkHttpClient.fromEnv();

MessageCreateParams params = MessageCreateParams.builder()
    .model(Model.CLAUDE_OPUS_5_6)
    .maxTokens(1024)
    .addUserMessage("What's 48 + 19?")
    .addTool(calculateSum)
    .build();

BetaToolRunner runner = client.beta().messages().toolRunner(params);
for (BetaMessage message : runner) {
    IO.println(message);
}
```